A developer weighs two patches to a machine-produced file in Anthropic's TypeScript SDK: a tiny tweak to an existing method's parameters, or a long new method of his own. He assumes the smaller one is safer.

The CLAUDE.md in anthropics/anthropic-sdk-typescript says what matters is where the lines go, not how many there are. New generator output is merged with hand edits, so an edit to a generated file survives regeneration but can conflict with it. Changing lines the generator writes, such as a method's parameters or how it builds the request, is likely to conflict the next time the spec changes. Adding a new file, a new method or a block in a method body is usually fine, even a large one.

His new method is thus the lower-risk patch. If he later resolves a conflict with a codegen push, he must not bring back code the generator removed.